A Go or C# service that logs how much of each Claude prompt came from the cache looks for `CacheReadInputTokens`, and it finds newly written tokens under `CacheCreationInputTokens`. The equivalent Java or PHP service uses `cacheReadInputTokens` and `cacheCreationInputTokens`. All of these report prompt caching activity in the response usage, and they correspond to the fields that the Claude API itself names `cache_read_input_tokens` and `cache_creation_input_tokens`.